Two scripts work with the same Claude Tag Bundle through the Claude Tag API (beta, Claude Enterprise organizations only). One audits the credentials that the Bundle holds and never alters them. The other adds credentials and rotates their secrets. Each script authenticates with an Enterprise Admin API key supplied in `ANTHROPIC_API_KEY`, but the keys need different scopes. For the auditing script, reading requires `read:claude_tag`. For the script that modifies credentials, making changes requires `write:claude_tag`.